**I told my team the Claude eval would cost "about $40" and got asked where that came from. What should I have sent?**

Send the math, so that the assumptions can be inspected. Begin with the pilot run's median input and output tokens and their range, apply the model's $/MTok (dollars per million tokens) prices to get a cost per case C, then multiply by cases and reps (repeats per case):

```
Pilot: M cases, median ~Xin / ~Xout tokens (range Xlo-Xhi).
At <model> prices ($A/MTok in, $B/MTok out): ~ $C/case (range $Clo-$Chi).
Full run = N cases × R reps × $C ~ $Y (range $Ylo-$Yhi), ~Z minutes.
```

Always include the low-to-high range and the expected duration in minutes. A reviewer can then see which number drives the total.